Agent Proxy carries the HTTP and HTTPS requests that Claude Tag (Claude in Slack) sends from a channel's sandbox. When it blocks a request because nothing allows the destination host, Claude reports the block in the Slack thread and names the host. An admin then adds that hostname as a domain entry, which allows one host with no credential attached for the channels its bundle applies to, and retries. Admins therefore don't have to predict the full list of hosts before work begins.